**Q: The Claude Console's authentication history says `match_subject_prefix`. My rule has `team-a/` and the token's subject is `Team-A/builder`. Why no match?**

Two things are wrong. That reason means the JWT's `sub` claim failed the `subject_prefix` of your Workload Identity Federation rule.

First, `subject_prefix` works as a prefix only when it ends in `*`. Any other value must equal `sub` exactly, so `team-a/` matches only the subject `team-a/`. Second, the comparison is case-sensitive, so `team-a/*` would still reject `Team-A/builder`.

Set the value to `Team-A/*` to accept every subject starting with `Team-A/`, or to `Team-A/builder` to accept that one subject alone.